Workload Identity Federation through SPIRE is not limited to containers. It authenticates workloads to the Claude API from Kubernetes pods, virtual machines and bare-metal hosts, anywhere SPIRE Agent runs. A Kubernetes cluster that has no SPIRE has a separate option, WIF with Kubernetes, which authenticates using the cluster's native projected service-account tokens instead of SPIRE-issued tokens.